**Objects keep arriving, yet a failure event came**

New objects are landing in a customer-owned storage bucket, but an endpoint for Claude API organization webhooks (beta) has just received `external_storage.failed`. The two observations don't conflict. Look for a setting that someone changed, such as a lifecycle rule added to the bucket, because such a change is enough to fail Anthropic's daily check even when writes work.